Exam week starts Monday, and a tutoring company's practice-question plugin is unusable after several uploads that each stalled. The developer has stopped trying and wants the previous release back for the tutors.

Claude Platform's Plugins API allows that after repeated `registration_pending` errors, which mean the files were stored but their skills were not fully registered with claude.ai. If an earlier version worked, set the plugin's `served_version_id` to that version. The server registers that version's skills again, which is the step that makes them usable by members.

The rollback has a permanent side effect: it pins the plugin, and the pin cannot be undone. From then on, an upload alone does not reach members or register anything. A corrected version is served only when someone sets `served_version_id` to it.